**Why Claude Tag spend can count without showing in a channel row**

Some Claude Tag spend counts against the organization's spend limit yet has no row on the usage page. It comes from Slack members with no connected Claude account who message Claude one-to-one on the organization's bill. An admin looking for that usage won't find it among the rows at `claude.ai/admin-settings/usage/claude-tag`, because the per-channel breakdown there covers channels and nothing else.